Menus for a food-truck ordering app are JSON files that Claude updates when prices change. The developer is adapting a snippet written in early 2025 and notices that newer examples call the file-editing capability something different.

Both refer to the text editor tool, Anthropic's predefined tool for viewing and modifying text files through the Messages API. It was renamed in `text_editor_20250429`, released on April 29, 2025 for Claude 4, so that its name reflected its `str_replace`-based architecture. The `str_replace` command swaps out text that matches exactly. With `text_editor_20250728`, which was identical to the April version apart from some fixes and the optional `max_characters` parameter, the name to send is `str_replace_based_edit_tool`. The `tools` argument in the Python SDK looks like this:

```python
tools=[
    {
        "type": "text_editor_20250728",
        "name": "str_replace_based_edit_tool",
    }
]
```